`params.thinking.block_binding.prefix_mismatch_behavior` is the full path of the prefix mismatch setting in a Claude Message Batches item. It decides what happens to a thinking block whose earlier content changed after Claude produced it, on models with preserved thinking such as `claude-sonnet-5-5`. The setting belongs to the beta `thinking-binding-controls-2026-08-01`. This fragment of one item shows the nesting:

```json
{
  "params": {
    "thinking": {
      "type": "adaptive",
      "block_binding": {
        "prefix_mismatch_behavior": "error"
      }
    }
  }
}
```

With `"error"`, the item resolves as `errored` if a block fails the prefix check.